A QA engineer wants to dump every frame of a test call to disk, unencoded, so a colleague can inspect it later. His first attempt kept only the last frame.

Appending solves that. The raw video capture guide in the Zoom plugin for Claude, written for the Zoom Windows Meeting SDK, opens `output.yuv` with `std::ios::binary | std::ios::app`, so each frame is added after the previous one. Frames are `YUVRawDataI420` objects in YUV420 format, with a brightness plane (Y) and two color planes (U and V):

```cpp
void SaveToRawYUVFile(YUVRawDataI420* data) {
    std::ofstream file("output.yuv", std::ios::binary | std::ios::app);

    size_t ySize = data->GetStreamWidth() * data->GetStreamHeight();
    size_t uvSize = ySize / 4;

    file.write(data->GetYBuffer(), ySize);
    file.write(data->GetUBuffer(), uvSize);
    file.write(data->GetVBuffer(), uvSize);

    file.close();
}
```

Order and length both matter. Y goes first at `width * height` bytes, followed by U and then V at `ySize / 4` bytes each.